ApolloConnectorsSpec, known as Connectors Spec, is a tool in Apollo GraphOS Tools, the hosted MCP server listed in the Claude marketplace as "GraphOS MCP Tools". It gives AI coding agents access to the official Apollo Connectors specification. That access is meant for two kinds of work on REST-to-GraphQL integrations: creating them and modifying them.